**Q: My Java travel app has a function that fetches weather. Do I have to scan user messages for keywords to work out when to call it, or can the Claude API help?**

The Claude API has a feature for this, called tool use, and the Anthropic Java SDK supports it. Tool use integrates external tools and functions into the model's responses. When it's appropriate, the response contains instructions for calling a tool or function, complete with parameters, in place of plain text.

Your part is to describe each tool with a JSON schema. The model relies on those schemas to determine when to use a tool and how to use it. For the weather function, the schema would describe parameters such as a location and a unit of temperature, and your application calls the function when the response requests it.